With a Developer API key copied to her clipboard, the author of an aquarium-care assistant in C# wonders where the key is supposed to go, and whether the client ships with some placeholder that she must overwrite.

In the Anthropic C# SDK, a Developer API key belongs in the `ApiKey` property of `AnthropicClient`, the client class that calls the Claude API. There is no placeholder: `ApiKey` has no default value. She has two ways to fill it. One is to assign it where the client is built:

```csharp
using Anthropic;

AnthropicClient client = new() { ApiKey = "my-anthropic-api-key" };
```

The other is to put the key in the `ANTHROPIC_API_KEY` environment variable, which corresponds to that property, and create the client without arguments:

```csharp
using Anthropic;

AnthropicClient client = new();
```